Because its scene files and render tools already sit on studio machines, an animation team runs its Claude Managed Agents file and shell work on its own hardware. The developer now wants the agent's scripts to call a texture library with a key that the agent never sees.

The feature that normally hides such a key is a vault credential of type `environment_variable`. The sandbox holds an opaque placeholder, and the real secret is substituted at egress, as the request leaves for the outside host.

That type is not supported with self-hosted sandboxes. In a `self_hosted` environment, your worker supplies and runs the file and bash tools, whereas `environment_variable` credentials require Anthropic-managed egress. The team therefore cannot combine the two. Work that depends on this credential type belongs in a `cloud` environment, where Anthropic runs the tools on the session's container.